A fundraising coordinator at a university keeps donor call lists by graduating class and wants to create a list for a new class, review all lists, and change several at once. The Zoom Contact Center API calls these campaign contact lists, and the Zoom plugin's endpoint reference shows one collection path carrying three methods:

```
GET   /contact_center/outbound_campaign/contact_lists   listCampaignContactLists
POST  /contact_center/outbound_campaign/contact_lists   createCampaignContactList
PATCH /contact_center/outbound_campaign/contact_lists   Batchupdatecampaigncontactlists
```

So the many-at-once change is a PATCH on the collection itself. When the coordinator needs just one list, the path becomes `/contact_center/outbound_campaign/contact_lists/{contactListId}`, where GET fetches it (`getCampaignContactList`), PATCH updates it (`updateCampaignContactList`) and DELETE removes it (`deleteCampaignContactList`).